Real-estate agents type a few notes about a house and watch a listing description appear on screen. The Java backend also needs the finished description as one object afterwards, so it can store the text and log token usage.

`MessageAccumulator` in the Anthropic Java SDK covers this in three steps. `MessageAccumulator.create()` makes the accumulator. `.peek(accumulator::accumulate)` passes it every streaming event while the rest of the pipeline keeps printing text. Once the stream finishes, `accumulator.message()` returns the complete `Message`.

```java
MessageAccumulator accumulator = MessageAccumulator.create();
try (StreamResponse<RawMessageStreamEvent> streamResponse = client.messages().createStreaming(params)) {
    streamResponse.stream()
        .peek(accumulator::accumulate)
        .flatMap(event -> event.contentBlockDelta().stream())
        .flatMap(deltaEvent -> deltaEvent.delta().text().stream())
        .forEach(textDelta -> System.out.print(textDelta.text()));
}
Message message = accumulator.message();
```

One warning applies: `accumulator.message()` throws unless the stream was read to its end. If an agent cancels midway and the backend stops consuming events, it cannot expect a message from that call.